The "setup" skill, part of the Patchstack plugin in the Claude marketplace, sets up Patchstack in the current JS/Node project. Its work has three parts. The skill checks the project's packages for known vulnerabilities, adds runtime protection, and gives the person one link with which to connect their Patchstack account.